On the train home, Marcus opens the Claude mobile app and looks for a way to send a recipe-scaling chat to his business partner at the bakery. He can't find one and wonders whether his Free plan is the reason.

His plan isn't the problem. Sharing a Claude chat with specific people, which means inviting them by email, is available on every plan: Free, Pro, Max, Ultra, Team and Enterprise. The restriction is the platform. The feature works on claude.ai on the web, and sharing from the mobile app isn't available yet. Marcus needs to open the chat on claude.ai on the web and send the invite from there.

His partner faces no such restriction. A Claude chat that someone has shared can be opened on any device.